**Run time of the Level 3 end-to-end evaluation**

The end-to-end evaluation of Level 3 (summary indexing plus re-ranking with Claude) in the July 2024 Claude Cookbook guide on Retrieval Augmented Generation (RAG) covers 100 questions. In the recorded run, with Claude 3 Haiku generating and Claude 3.5 Sonnet judging, it finished in 10:31, about 10.5 minutes or roughly 6.3 seconds per question. Running the evaluations in full may hit rate limits, depending on the usage tier. Skipping the end-to-end evaluation is an option for conserving tokens.